**How do I point the SDK at my `org:admin` federation rule?**

*The rule exists in the Claude Console. What does my Python automation need to use it?*

Set the Workload Identity Federation environment variables:

```bash
export ANTHROPIC_FEDERATION_RULE_ID=fdrl_...
export ANTHROPIC_ORGANIZATION_ID=00000000-0000-0000-0000-000000000000
export ANTHROPIC_SERVICE_ACCOUNT_ID=svac_...
export ANTHROPIC_IDENTITY_TOKEN_FILE=/path/to/jwt  # or ANTHROPIC_IDENTITY_TOKEN
unset ANTHROPIC_API_KEY ANTHROPIC_AUTH_TOKEN
```

Then construct the Claude Python SDK client with no arguments:

```python
client = anthropic.Anthropic()
```

The service account ID is the rule's target account. `ANTHROPIC_API_KEY` and `ANTHROPIC_AUTH_TOKEN` both take precedence over federation, which is why you unset them. Add `ANTHROPIC_WORKSPACE_ID` only if the rule is enabled for all workspaces or more than one. The SDK also accepts these settings as explicit constructor arguments.